**Getting a generated prompt that can be passed straight on**

Mei has one model draft instructions for another. She trims introductory chatter from each draft by hand, and some drafts ask for full-year comparisons although the reader holds only one quarter's file.

The Python example in the Claude Cookbook recipe "Using Haiku as a sub-agent" covers both points in its request to the orchestrator, Claude Opus 5.5 (`claude-opus-5-5`), which writes the prompt for the Claude Haiku 5.5 sub-agents that read the PDFs. The request includes these two sentences:

```text
Each sub-agent only has access to a single quarter's earnings report. Output only the prompt and nothing else.
```

The first states what each sub-agent can see. The second matters because the recipe uses the response text directly: it is stored as `haiku_prompt` and sent unchanged to each sub-agent as `{"type": "text", "text": haiku_prompt}`.